For a solar-panel installer, the job-scheduling tool has answered in claude.ai for months, so a tool call that succeeds today says little about the second deployment a developer just brought up. This is another Docker Compose install of an existing Claude Enterprise MCP tunnel, and the evidence must come from the new install's own `mcp-proxy` log, which is the log of the tunnel stack's proxy.

Servers that already have a connector don't need a new one. A member asks Claude to use one of the connector's tools, and within 2 minutes the developer runs this against the new install:

```bash
docker compose logs --since 2m mcp-proxy | grep "request completed"
```

The developer repeats the call and the command until this install's log shows `request completed` with status `200` or `202`. A passing line on the older install doesn't verify the new one.